A `tool_choice` of `any` or `tool` makes the Claude API's tool use system prompt 120 tokens longer than `auto` or `none` on four models. That prompt is the one the API adds automatically when a request uses `tools`. The counts, which assume at least one tool is provided, are:

| Model | `auto`, `none` | `any`, `tool` |
| :---- | :---- | :---- |
| Claude Opus 5 | 286 | 406 |
| Claude Haiku 5.5 | 286 | 406 |
| Claude Opus 4.8 | 290 | 410 |
| Claude Sonnet 5 | 354 | 474 |